A theater's costume department is building a searchable inventory, and its photos are scattered. Some were just snapped backstage and exist only as bytes in the app. Others appear in the company's online production gallery. The developer wonders whether everything must be gathered into one place before Claude can describe it.

Nothing has to move, since the Claude Messages API has three image source types and each names a different origin:

- `base64` puts the encoded picture data into the request itself, which suits the fresh backstage shots.
- `url` supplies the picture's web address, which suits the gallery photos.
- `file` references an image that was uploaded through the Files API, so it applies once a costume photo has been uploaded that way.

The developer picks the type per photo and writes it in the image block's `source` object. Pictures should be `image/jpeg`, `image/png`, `image/gif` or `image/webp`.